**Q: We're on Claude Enterprise and getting ready for the HIPAA configuration. How do I push developers to log in to Claude Code with their claude.ai account rather than the Console or an API key?**

Add `forceLoginMethod` to the managed settings that your organization deploys, and set it to `"claudeai"`:

```json
{
  "forceLoginMethod": "claudeai"
}
```

Claude Code then directs developers to claude.ai sign-in instead of Claude Console. The API key part comes with it: when either `forceLoginMethod` or `forceLoginOrgUUID` (the key that holds your organization ID) is set, Claude Code refuses sessions that authenticate with `ANTHROPIC_API_KEY`, `ANTHROPIC_AUTH_TOKEN`, or `apiKeyHelper`. Managed settings apply whether or not the HIPAA configuration is in effect, so you can deploy this before your Primary Owner applies it. Some sessions, such as Claude Console sign-ins and federation credentials, can still run without the HIPAA configuration.